An enterprise administrator is reviewing every tool an add-on exposes before his company's research group uses it in Claude. He has already noted the DrugBank plugin's query tools and its project and block tools, and he wants to be sure his inventory is complete.

The DrugBank plugin for Claude lists five more tools at the end of its tool list:

```
create_monitor
monitor_block
list_monitors
pending_changes
adopt_fetch
```

These appear alongside read-only query tools such as `explore_schema` and `run_query`, and project tools such as `create_project` and `add_data_block`. He adds all five names to his inventory. DrugBank states that an organization's administrators can limit which actions are allowed, so a complete list is a useful starting point for deciding what his group may do. The plugin connects to DrugBank's Biopharma OS and requires an active account.